# Code review: retry logic for activating a Google Cloud Storage bucket

This Python helper decides what to do after an Admin API request to activate External Storage fails. The bucket is customer-owned storage on Google Cloud Storage for Enterprise Frontier Safeguards (EFS, in beta). The arguments are the HTTP status, parsed JSON body, and response headers.

```python
def next_step(status, body, headers):
    code = body["error"]["details"]["error_code"]
    if status == 503:
        return ("retry", int(headers["Retry-After"]))
    return ("retry", 0)
```

**Comment 1: the code can be absent.** Anthropic returns a 400 without `error.details.error_code` when it refuses the bucket's region, project number, or name, and the `message` says what to do. A 503 without a code means Anthropic couldn't run its check. The first line crashes on both.

**Comment 2: there are two 503s.** `authorization_check_unavailable` means Anthropic's approval couldn't be checked, and it comes with `Retry-After` in seconds. The codeless 503 calls for another try in a few minutes.

**Comment 3: 400s need action.** For `storage_verification_failed`, someone must follow each `message` in `failed_checks`, wait 10 minutes after applying the setup again, and then resend, or activate new External Storage if a message asks for one. `grant_required` concerns approval: on activate and register it is about the organization, and on attach it is about the workspace.

```python
def next_step(status, body, headers):
    details = body["error"].get("details") or {}
    code = details.get("error_code")
    if status == 503 and code == "authorization_check_unavailable":
        return ("retry", int(headers["Retry-After"]))
    if status == 503 and code is None:
        return ("retry", 180)  # our choice for "a few minutes"
    if code == "storage_verification_failed":
        return ("fix", [c["message"] for c in details["failed_checks"]])
    if code == "grant_required":
        return ("check_approval", None)
    return ("read_message", body["error"])
```

The caller should cap retries and tell the Anthropic account team if the codeless 503 keeps recurring.